**Q: Which `claude-api` skill subcommands concern my product's end customers, and do they share requirements?**

Two do, and their requirements overlap only partly.

`/claude-api user-profiles` changes your code so that it creates user profiles and attributes requests to the end customers who reach Claude through your product. It is part of the skill as bundled with the latest version of Claude Code.

`/claude-api customer-zdr-eligibility` writes code that checks which end customers are eligible for zero data retention (ZDR). It also needs the latest Claude Code, and it has three further limits: it is unavailable when telemetry is off, when Claude Code runs through a cloud platform, and when Claude Code runs through a Claude apps gateway.